A poet on a small budget would like a dated record for each finished poem, and she needs to know what a single registration costs if her AI assistant does it for her.

On spArxx.io, a blockchain timestamping connector listed in the Claude marketplace, prices are quoted in a unit called spArks. An agentic timestamp, meaning one registered by an AI agent, runs at 20 spArks, or about $0.20. spArxx.io says this is the lowest rate on its platform. That comparison covers spArxx.io's own rates only.

She can also ask about cost from inside a conversation. The connector's tools include `get_pricing` and `get_balance`, and spArxx.io says the connector lets an AI check the user's balance mid-conversation without app-switching.